Daniel manages a shared lab workstation and needs to know how long to reserve its GPU for the last check on a colleague's shortlist of designed binders. The step catalogue of Binder Gauntlet, in Anthropic's anthropics/life-sciences repository, covers this as step 6, the final pass with a held-out predictor, meaning a structure predictor kept out of the earlier screening. It is one run, and for roughly thirty selected designs the catalogue lists it as typically well under an hour. Daniel should treat that as an order of magnitude only. The catalogue's times assume one data-centre GPU with 40 GB of memory or more, and they vary with the tool, the build, the GPU and the sequence lengths. Its advice is to time a first small batch and plan from that measurement.